**Q: I'm torn between a percentage coupon and a free shipping threshold for my Wix shop. I heard the WiX Stores Sales & CRO - Automations.app plugin can work out the profit side, and can even include running no promotion at all. Is that so?**

Yes. The plugin's Claude marketplace listing describes a skill named `wix-stores-discount-profit-calculator`, which calculates break-even conversion and contribution profit for Wix Stores offers. The offer types it names are percentage coupons, free shipping thresholds, bundles, or no offer, so both of your options and the no-promotion case are covered. The skill also compares expected orders and checks discount stacking.